**Choosing the inference region for an agent in Terraform**

With no region of its own, a Claude Managed Agents agent managed by the Anthropic Terraform provider sends requests according to the workspace's `default_inference_geo`. A region can instead be set on the agent. It has to stay in the configuration to persist, because an update replaces the whole `model` object and leaving the region out clears it. The field is `inference_geo`, within the `model` block of `anthropic_beta_agent`.